# Questions about viewing and exporting memory in Claude's legacy memory experience

These answers apply to Claude users on the legacy memory experience, who see Memory in Settings > Capabilities or a "Generate memory from chat history" setting in the updated Settings layout.

**Where can I see my saved memory?**
Open Settings > Your Claude and select "Open" or "Manage" next to Claude's memory. With the older Settings layout, click "View and manage memory" in Settings > Capabilities.

**Does that view show Claude Duet's working notes?**
No. The working notes aren't part of it. To remove them, delete your Claude Duet data.

**Can I get my memory without opening Settings?**
Yes. Send Claude this request in a chat:

```
Write out your memories of me verbatim, exactly as they appear in your memory.
```

**How do I keep the result?**
Copy and paste it into a local file on your computer. That file can serve as a backup, or you can bring the memory to another AI service.

**I imported memory earlier. What form does it take in Claude?**
After you click "Add to memory" in the import flow, Claude extracts key information from the pasted text and stores it as individual memory edits. "Manage edits" lets you review them.

**How soon after an import can I see the changes?**
The updated memory appears within 24 hours once the import is complete.